**Comparing `oxylabs-web-api` and `oxylabs-web-research`**

Oxylabs publishes a plugin in the Claude marketplace called Oxylabs Web API, which brings live web search, page reading and company lookup to Claude. The plugin ships with a connection to `mcp.oxylabs.io`, itself named Oxylabs Web API, and with two components. The table sets the components side by side as the marketplace listing describes them.

| | `oxylabs-web-api` | `oxylabs-web-research` |
|---|---|---|
| Stated job | Search the live web and read any web page | Answer a question from live web sources |
| Method | Works through the Oxylabs Web API, via its MCP (Model Context Protocol) tools | Uses the Oxylabs Web API to search and then read the pages |
| Search ranking | For the target country | For the target country |
| Page format | Full pages returned as clean Markdown | Full pages read as clean Markdown |
| Citations | Not part of the stated job | Given with the answer |

The two have much in common. Both rely on the Oxylabs Web API, both rank search results for the country being targeted, and both handle whole pages in Markdown, a plain-text formatting syntax.

They differ in what they set out to deliver. The `oxylabs-web-api` component is described by its operations, which are searching and reading. The `oxylabs-web-research` component is described by its result, a cited answer, and its description gives an order of work in which the search comes first and the reading of pages follows.